**Who is Mojo — Pocket Capture meant for? I run our field sales pipeline and I'm tired of tools that just add steps.**

By its own description, it is aimed at someone in your position. The Mojo — Pocket Capture listing in the Claude marketplace says the connector is built "for the operator who wants more leverage over their pipeline, not more process." The connector lets you ask Claude about your captured leads, funnel and capture setup in plain language, for example who to follow up with or how a capture point is converting, and it can propose new forms as drafts for you to approve.